On a Friday afternoon, the lone engineer at a community-garden scheduling app ticks the terms checkbox in the AWS Console so that the app can use Claude with charges on its AWS bill. She submits the form and gets a red failure message. Her first instinct is to open a support ticket.

She is signing up for Claude Platform on AWS, the Anthropic-operated Claude platform that is accessed and billed through an AWS account. The banner she sees is a known one:

```
Sign-up failed: Failed to enable OutboundWebIdentityFederation
```

When this banner appears on the first submit, the fix is to click **Continue** again on the same sign-up page. The message refers to an enablement in AWS IAM, the access control layer of the account, and that enablement can take a moment to take effect. A second click on **Continue** is the step to try before she writes any ticket.